The server Helm chart for self-hosted Claude Managed Agents can turn on the Prometheus metrics endpoint, and when it does, the endpoint listens on port 9464 of every server pod. This differs from the `localhost:9464` default that only the same machine can reach. The endpoint asks for no credential, so anything with a route to a pod's address can reach it unless a NetworkPolicy blocks that traffic.